**`SkeletonDemo`: what it links against**

`SkeletonDemo` is the executable of the Linux GTK sample in the Zoom plugin's "SDK Wrappers and GUI Integration" guide, part of Anthropic's knowledge-work-plugins repository. Its CMakeLists.txt uses `target_link_libraries` to link four things: `${GTKMM_LIBRARIES}`, `${SDL2_LIBRARIES}`, `${ALSA_LIBRARIES}` and the native Zoom Video SDK library, given by the path `${CMAKE_SOURCE_DIR}/lib/libvideosdk.so`.

```cmake
target_link_libraries(SkeletonDemo
    ${GTKMM_LIBRARIES}
    ${SDL2_LIBRARIES}
    ${ALSA_LIBRARIES}
    ${CMAKE_SOURCE_DIR}/lib/libvideosdk.so
)
```